**Why the helper's text doesn't appear on the main stream**

Arjun built a dashboard for a market research team. The lead agent's words appear as they are generated, but when it delegates to a helper, the screen stays blank for minutes. He suspects a bug in his stream reader.

His reader is working as designed. In Claude Managed Agents (beta header `managed-agents-2026-04-01`), text previews, the partial text shown while the model generates, are thread-scoped: a connection previews only the thread it reads. The session-level stream previews the primary thread, where the coordinator runs. A child thread's previews appear only on that child's own stream:

```
GET /v1/sessions/{session_id}/threads/{thread_id}/stream
```

That stream accepts the same `event_deltas` parameter as the session-level one. To fill the blank stretch, Arjun opens it for the helper's thread in addition to his existing connection. In Python, `event_deltas` on thread streams needs `anthropic>=0.118.0`.